A recipe app keeps its data format in a JSON file, with nutrition details nested inside each recipe. The developer wants Claude to turn blog posts into that format and is checking what the file needs before sending it.

Structured outputs on Claude Platform make Claude's response follow a JSON schema passed in `output_config.format`. A raw schema sent this way needs `additionalProperties` set to `false` on every object. Setting it on the outer object alone is not enough, because the nested `nutrition` object needs it too:

```json
{
  "type": "object",
  "properties": {
    "title": {"type": "string"},
    "nutrition": {
      "type": "object",
      "properties": {"vegetarian": {"type": "boolean"}},
      "required": ["vegetarian"],
      "additionalProperties": false
    }
  },
  "required": ["title", "nutrition"],
  "additionalProperties": false
}
```

He goes through the file, finds each `"type": "object"`, and adds the setting before placing the result under `schema` with `type` set to `"json_schema"`.